**Q: My understanding is that a Zoom Video SDK bot on Linux has to subscribe explicitly before raw audio callbacks come in, and that doing it right after joining is fine. Correct?**

Yes on both counts. In the Zoom plugin's Video SDK Linux guide, raw audio capture begins by getting the audio helper from `video_sdk_obj`, the SDK object, and calling `subscribe()` on it. The guide names two places for that call: `onSessionJoin` or `onUserAudioStatusChanged`.

```cpp
IZoomVideoSDKAudioHelper* audioHelper = video_sdk_obj->getAudioHelper();
audioHelper->subscribe();
```

Once the bot is subscribed, audio arrives in callbacks such as `onMixedAudioRawDataReceived(AudioRawData* data_)`, which delivers the mixed audio of all participants as an `AudioRawData` object.